`open_pull_request` is the custom tool through which the agent in the Sentry autofix quickstart (`managed-agents/sentry-autofix`) gets a pull request opened. The host server answers the call using its own GitHub token, and it takes the repository, the base branch and the `Fixes` line from its config and the webhook. The host also reads the agent's text as Sentry's and GitHub's own parsers would. A title or body that would close another issue, such as one containing `Closes #12`, is defused, and a branch whose commit messages would close another issue is refused.